To have AI read a message before something is done with it, an action handler in Anthropic's email-agent demo loads the email by ID, places `email.body` in a prompt for `context.callAgent`, and uses the analysis to take a step such as emailing engineering with `context.sendEmail`. A summary is returned at the end. The example caps `maxTokens` at 1000. Within the claude-agent-sdk-demos repository, the action-creator skill labels this pattern AI-Powered Email Processing.

```typescript
const email = await context.emailAPI.getEmailById(emailId);
const analysis = await context.callAgent({
  prompt: `Analyze this bug report: ${email.body}...`,
  maxTokens: 1000
});
```